In the back office of a language-learning app, clicking a row opens a detail panel with a "Remove" button. Some rows stand for a whole grammar-drill ability of the app's Claude agent, and indented rows stand for one revision of it. The developer needs to know which URL each panel calls.

These rows map to the two single-item paths of the Claude Skills API, and each path takes `GET` and `DELETE`. A top-level row is a skill, and an indented row is one version of that skill.

```
GET    /v1/skills/{skill_id}                      GetSkill
DELETE /v1/skills/{skill_id}                      DeleteSkill
GET    /v1/skills/{skill_id}/versions/{version}   GetVersion
DELETE /v1/skills/{skill_id}/versions/{version}   DeleteVersion
```

The panel can therefore store one path per row, send `GET` to fill in the details and send `DELETE` to the same path when the button is pressed. The Skills API is out of beta and needs no `anthropic-beta` header.